**Exact command the clinical-trial-protocol skill uses to build the final protocol file?**

It is a single `cat` call that joins the three section files in order and writes the result to `waypoints/protocol_complete.md`:

```bash
cat waypoints/02_protocol_foundation.md waypoints/03_protocol_intervention.md waypoints/04_protocol_operations.md > waypoints/protocol_complete.md
```

This is part of Step 5, "Concatenate Final Protocol", of the clinical-trial-protocol skill in the healthcare plugin of Anthropic's anthropics/healthcare repository. The order matters because the foundation file holds Sections 1-6, the intervention file Sections 7-8 and the operations file Sections 9-12. After running the command, the skill has Claude confirm that the output file was created, check its size and line count to make sure all content made it in, and display the file statistics.